# Zoom Meetings and Zoom Webinars Compared

Anthropic's knowledge-work-plugins GitHub repository contains a partner-built Zoom plugin (partner-built/zoom-plugin), a Claude plugin for planning, building and debugging Zoom integrations. Its meeting-sdk skill includes a webinars reference, which states that the Zoom Meeting SDK can join webinars as well as meetings and then covers the features that belong to webinars.

The reference sets the two formats side by side:

| Feature | Meeting | Webinar |
|---|---|---|
| Max participants | 100-1000 | 500-50,000 |
| Participant roles | Host, co-host, participant | Host, panelist, attendee |
| Attendee video | Yes | No (view-only) |
| Attendee audio | Yes | Raise hand to unmute |
| Q&A | No | Yes |
| Registration | Optional | Common |
| Practice session | No | Yes |

Both formats have a host. Below the host the roles diverge: a meeting has co-hosts and participants, while a webinar has panelists and attendees. Only the webinar offers Q&A and a practice session, and registration, an option for meetings, is common for webinars.

The attendee role carries the sharpest restrictions. According to the Zoom plugin's reference, a webinar attendee can watch video and listen to audio but cannot send video. Unmuting oneself is not allowed either, because the attendee must be promoted first. Three ways of taking part stay open: the attendee can ask a question through Q&A, raise a hand, and send chat to the panelists or to everyone, provided chat is enabled.